A housing clinic is adding consumer cases this spring, and its supervisor, Beatriz, wants the student instructions ready early. The clinic's setup still lists only housing. In the legal-clinic plugin from Anthropic's claude-for-legal repository, `/legal-clinic:build-guide` checks the chosen practice area against the practice areas listed under `## Clinic profile` in the clinic's CLAUDE.md file.

When the area is missing there, the skill still writes the guide. It also warns that the student-facing skills won't route intakes to this area until the profile lists it. The area can be added later with this command:

```
/legal-clinic:cold-start-interview --redo
```

Beatriz can therefore finish her consumer guide today. Until she updates the profile to include consumer, the student-facing skills will not route intakes to that area.